**I copied a key exactly as Anthropic's self-hosted pages print it, and my Claude Managed Agents server refuses it. Did I misread something, or are the docs wrong?**

When a self-hosted Claude Managed Agents server rejects a setting that the self-hosted documentation shows, the fix is to upgrade the server.

It's still worth comparing your YAML against a reference before you do that. At the top of the release archive is `cma-server.example.yaml`, which annotates the common setting keys, so you can check your spelling and nesting against it. It covers the common keys, which means that a less common setting may be absent from it. If your key matches the documentation and the server still rejects it, upgrade.